**Q: I figured transcripts get cleared automatically once my agent finishes its job. Is there really anything for me to clean up?**

There is. A session in Claude Managed Agents is a stateful resource, and its transcript persists until you delete it. Finishing the work doesn't remove it, so deletion is a step that you take.

That persistence sits alongside the data-handling status: Managed Agents is not eligible for zero data retention (ZDR), except for self-hosted Managed Agents under Legacy ZDR. The same status covers dynamic workflows, the beta feature in which the session's agent writes a program that runs many agents and combines their results.